**`claudeSecurityPluginFindingId`**

`claudeSecurityPluginFindingId` is the id of a finding in the results of an attack surface analysis run by the Claude Security plugin for Claude Code. The id is not stable when code shifts position: it changes when the finding's line moves. A finding that ends up on a different line therefore carries a different value of `claudeSecurityPluginFindingId`.